Reviewing many critical changes means knowing which ones are pending and what each one alters. One engineer on the Claude Code team handles this with an artifact showing all changes awaiting their review, with before-and-after views and short videos of the UX flows. Scheduled tasks, which were formerly called routines and are in research preview, let Claude keep it fresh. "How the Claude Code team uses Artifacts" by Kevin Martin names it a personal review queue.